Habit challenges such as "Drink more water" need a title and a duration before a wellness app can schedule them. Its developer asks Claude for a sentence and then hunts for the number, which breaks when the reply spells it out as a word.

Structured output removes the parsing. With Claude for Foundation Models, the beta Swift package that serves Claude through Apple's Foundation Models framework (OS 27 betas), mark a struct `@Generable`, describe each property with `@Guide`, and pass the type as `generating:`.

```swift
@Generable
struct Challenge {
  @Guide(description: "Short title") var title: String
  @Guide(description: "Length in days") var days: Int
}

let response = try await session.respond(to: "Suggest a hydration challenge.", generating: Challenge.self)
print(response.content.days)
```

The value comes back through Claude's structured outputs feature, so the model's capabilities must include it. All compiled-in `ClaudeModel` constants do; otherwise the package throws `LanguageModelError.unsupportedGenerationGuide`.